**Which regulatory items get a deep read**

Only the items that make it past the materiality filter are candidates for deep reading. For the full set of regulatory items pulled from feeds, the job is to classify and enrich rather than to read each one completely. That limit is listed among the things not done by the `reg-feed-watcher` skill, which checks regulatory feeds in the regulatory-legal plugin of Anthropic's claude-for-legal GitHub repository.